A marketing group's finance tool keeps its own table of claude.ai project IDs, gathered over time from several exports, including one from a partner agency that has a separate organization. When the tool pushes budget codes to those projects, a batch of rows fails with `404`.

The tool is calling the Admin API for project tags, which is in beta for eligible Claude Enterprise organizations. A project tag is a label such as `cost_code` set to `CC-4410`, used to group usage and cost in reports. Two causes match this table. Requests to the project tag endpoints for a deleted project return a `404` error, and so do requests for another organization's project.

The developer should sort the failing rows accordingly: remove the partner agency's IDs, then check which of the group's own projects were deleted. Archived projects aren't the cause, since their tags can be read and set normally.